`tool_choice` (`toolChoice` in Java and PHP, `ToolChoice` in C# and Go) accepts two types on Claude Opus 5.6: `auto`, the default, and `none`. Forcing a tool call is not possible, and a Messages API request that tries can return a 400 error. Migrations from Claude Opus 5, Claude Opus 4.8, Claude Opus 4.7 and Claude Sonnet 5 are affected by this change. To get a tool call, ask for it in the prompt.